Zero Data Retention (ZDR) does not apply to Claude Science. Anthropic describes Claude Science as a stateful product whose sessions, artifacts, and provenance bundles require storage to function. ZDR is available on the Claude Platform (API) and Claude Code for approved customers. Separately, Claude Team and Enterprise plans support custom data retention.